The `cma-server.session` label on a sandbox container of the self-hosted Claude Managed Agents Compose stack identifies the session behind that container. Combine it with the `cma-server.sandbox` filter, in the terminal used for Compose, to print one session ID per container:

```bash
docker ps --filter label=cma-server.sandbox --format '{{.Label "cma-server.session"}}'
```

A session still waiting for a worker is absent from the output, since it has no container yet.